A teacher finishes a worksheet with Claude and wants it in her Google Drive without first hunting for the file on her laptop. In Claude Desktop on 3P, where her school's administrator deployed Google's Drive server as a managed MCP server, she can click the **Google Drive** button on the file's card to upload the file herself.

There is one exception. The button's upload isn't available when the Drive server's `toolPolicy` blocks `create_file`. `toolPolicy` is the part of a server's entry in `managedMcpServers` that sets each tool to `allow`, `ask`, or `blocked`, so this line in the Drive entry stops the upload:

```json
"toolPolicy": { "create_file": "blocked" }
```

If the teacher can't upload this way, that rule is the setting for the administrator to check.